An administration shell that worked earlier can begin failing with 401 errors, because the admin token exported from the `ant` CLI for the Claude API doesn't last long and isn't refreshed in the environment. Recovery has two stages. First, export a token again from `ant auth print-credentials --profile admin --access-token`, which replaces an expired one. If that doesn't stop the errors, sign in again with your original login command, such as `ant auth login --profile admin --admin`, and export again. The variable being refilled each time is `ANTHROPIC_AUTH_TOKEN`.